**Got an answer from the Claude API that looks wrong. Any way to see how it got there?**

Use chain-of-thought verification. Run the request with thinking, the Claude feature that returns reasoning in `thinking` blocks, and set its display option as follows:

```text
display: "summarized"
```

When an answer looks wrong, read the summarized reasoning in the `thinking` blocks of the response. That review can reveal faulty logic or faulty assumptions behind the answer. Bear in mind that with this setting you are reading a summary of the reasoning. The method is one of the advanced techniques for dealing with hallucinations, which are outputs that are factually incorrect or inconsistent with the given context. It sits alongside comparing repeated runs and asking follow-up verification prompts.